`/commercial-legal:matter-workspace` is the command that runs the `matter-workspace` skill in the commercial-legal plugin of Anthropic's claude-for-legal repository. The skill manages per-client workspaces, and its argument hint is:

```
argument-hint: "<new | list | switch | close | none> [slug]"
```

The first part names a subcommand, and the optional slug is a matter's short identifier. The skill's instructions tell Claude to dispatch on the first token of `$ARGUMENTS`, so that first word determines which subcommand logic runs.